The kiosk at a ski-rental shop should display only Claude's fitting advice, but Marisol's first attempt shows IDs and token counts along with it. A Messages API reply keeps its answer in content, a list of blocks that each have a type. The Claude API quickstart loops over those blocks and prints only the text ones. In the Anthropic TypeScript SDK, where `message` is the reply:

```typescript
for (const block of message.content) {
  if (block.type === "text") {
    console.log(block.text);
  }
}
```

The test for a text block looks different in the other SDKs. Python compares with `block.type == "text"`. C# calls `block.TryPickText(out var textBlock)` and then reads `textBlock.Text`. Go uses the type assertion `block.AsAny().(anthropic.TextBlock)` and reads `textBlock.Text` when the assertion succeeds. Marisol sends each block's text to the kiosk screen in place of the full response.